**One request is always refused, two may end your run**

Of the requests you might send to a Claude Managed Agents (beta) session that has an open dynamic workflow run, archiving and deleting carry the risk of lost work: the server might accept them and end the run, or might answer 400 regardless of session status. Hold both back while the run's output is still needed. Changing the session's `agent` through `sessions.update()` is refused with a 400 whether the run is paused or not. That refusal reports `workflow_run_open`, and a refused archive or delete can show the same value in `error.details.error_code`.